**`additionalRedirectReferrerHosts` in `inferenceGatewayOidc` (Claude Desktop on 3P)**

`additionalRedirectReferrerHosts` is a space-separated string of hostnames that Claude Desktop on third-party (3P) also accepts as the referrer of the gateway sign-in callback, besides the authorization URL's host. If the app rejects the callback because of its referrer, the app log names the rejected host, and you add that hostname here. The attribute belongs to `inferenceGatewayOidc`, which is deprecated but keeps working.